**I've recreated the egress certificate authority and gateway key for self-hosted Claude Managed Agents on Kubernetes. Does anything need restarting?**

Yes, two things: the servers and the egress gateway, the proxy that stands between sandboxes and the internet. Restarting them is the last part of renewing the certificate.

```bash
kubectl -n cma-server rollout restart deployment -l anthropic.com/role=server
kubectl -n cma rollout restart deployment/cma-egress
```

The first command selects the server deployments in the `cma-server` namespace by the label `anthropic.com/role=server`. The second targets the gateway's own deployment, `cma-egress`, which lives in the `cma` namespace. Do the renewal at a time when no session is running.